**Which tools does the Rampify plugin expose to Claude, apart from the Discovery research ones?**

Rampify's listing in the Claude marketplace names these tools outside Discovery research.

Crawling, generation and derivation: `crawl_site`, `generate_meta`, `generate_schema`, `generate_description` and `derive_keyword_clusters`.

Creation: `create_campaign`, `create_content_spec`, `create_feature_spec`, `create_keyword_cluster`, `create_product`, `create_project`, `create_spec_criterion`, `create_spec_task` and `create_tracked_link`.

Deletion: `delete_keyword_cluster`, `delete_product`, `delete_spec_criterion` and `delete_spec_task`.

Each of the four deletion tools has a creation tool with the matching name, for keyword clusters, products, spec criteria and spec tasks. The listing also includes six tools prefixed `discovery_`, which belong to Discovery research.